`report_integrated_get` is the TikTok reporting tool used by the business-pulse skill in Anthropic's Small Business plugin. When TikTok Ads is connected, the skill calls it to report ad spend, results and cost per result. The figures cover the last 7 days and are compared with the prior 7 days. In the finished report, this Ads section sits beside the sales trend. It appears only if the TikTok Ads connector is available.